A recipe app's Go backend reloads a saved Claude API request and raises the output limit before retrying. The developer sets the new number on the struct, but the outgoing body still shows the old one.

```go
var params anthropic.MessageNewParams
if err := params.UnmarshalJSON(b); err != nil { // b is the saved JSON
	panic(err)
}
param.SetJSON(b, &params)

params.MaxTokens = 2048 // not sent; the JSON in b is sent
```

The cause is `param.SetJSON`, the Anthropic Go SDK function (v1.20.0 or later) that attaches raw JSON to a parameter struct. Once it has been called on a `MessageNewParams`, the SDK sends the attached JSON in place of the struct's body fields, even if one of them is changed. The fields filled by `UnmarshalJSON` are there for the code to read. For a different limit to go out, the new value has to be in the JSON that is passed to `param.SetJSON`.